Before a single question is asked, a city library's staff assistant on the Claude API already carries two loads: definitions for dozens of catalog and booking tools, and pages of procedures for jobs such as cataloging a donated map. The developer wants both to shrink and wonders whether one feature handles them.

They call for two features:

| What is taking up context | Feature |
| --- | --- |
| Many tools, only a few relevant per request | Tool search: Claude searches the tool set and loads only the relevant schemas |
| Task-specific instructions needed only sometimes | Skills: Claude sees each skill's description and reads the full `SKILL.md` when the task calls for it |

The catalog and booking tools go to tool search, and the map procedure becomes a skill. Both patterns keep the fixed context small and load detail on demand.